Renata, newly hired as head of operations at a regional lender, notices that her teams work late every week and still fall behind on what customers ask for. She wonders whether this is peculiar to her firm. Chapter 02 of Anthropic's financial services guide to building autonomous AI agents, titled "Why financial services institutions need AI agents (now)", says the pattern is common: most financial services teams are "drowning in manual work" while trying to meet rising customer expectations, and existing solutions aren't fitting the bill. The chapter adds that the distance between what a team has to deliver and what its current tools allow keeps widening, and that this costs more than money. For Renata, the guide's claim is that this gap grows over time, which is the chapter's argument for why institutions need AI agents now.